**The Operator service account setting**

**Operator service account** is a setting on an OAuth app's **Client authentication** tab in the Claude Console. It names the non-human account that bills customers under Linked billing, which is in beta. First create a service account and its federation rule, then select the account in this setting and click **Save**. Pick a service account that isn't the operator of another app, because each app needs its own. These steps require the Admin role in your Claude organization.